**Can I ask Claude on Bedrock to summarize the conversation so far?**

*I'm new to this. My Python app keeps a chat history, and I'd like a built-in way to have it summarized. Does one exist on Amazon Bedrock?*

It does, in beta, and it's called compaction on demand. On the `bedrock-runtime` endpoint, send the `compact-2026-09-04` beta together with `compaction={"type": "summarize"}` through the beta messages method of the Anthropic Python SDK:

```python
from anthropic import AnthropicBedrock

client = AnthropicBedrock(aws_region="us-west-2")

response = client.beta.messages.create(
    model="global.anthropic.claude-opus-4-6-v1",
    max_tokens=16000,
    betas=["compact-2026-09-04"],
    messages=[
        {"role": "user", "content": "Name the main entities for a recipe app."},
        {"role": "assistant", "content": "Recipe, Ingredient, and Step."},
        {"role": "user", "content": "Now suggest field names for Recipe."},
    ],
    compaction={"type": "summarize"},
)
print(f"Stop reason: {response.stop_reason}")
```

Get the SDK with `pip install -U "anthropic[bedrock]<2"`. That version bound matters for the 4.6 model shown, which doesn't support API version `2026-10-21` on Bedrock.